Turning down a request for an unavailable product, stating business hours, explaining car coverage, explaining electric car coverage and beginning a quote are five distinct support tasks. Anthropic's customer support agent example for the Claude API demonstrates each with one sample conversation, using commercial insurance as the unavailable product. No task is repeated across the set. These five exchanges for the Acme Insurance chatbot make up the Python constant called `EXAMPLES`.